**Q: What should the top level of a TypeScript MCP server project look like, and which file actually gets run after a build?**

The Node/TypeScript guide in Anthropic's mcp-builder skill, written for v1 of the MCP TypeScript SDK, lays out the project root like this:

```
{service}-mcp-server/
├── package.json
├── tsconfig.json
├── README.md
├── src/
└── dist/
```

Three files sit at the root: `package.json`, `tsconfig.json` and `README.md`. Source code goes in `src/`, where `index.ts` is the main entry point that initializes `McpServer`. The `dist/` folder holds the built JavaScript files, and its entry point is `dist/index.js`. The project folder takes the server's name in the guide's `{service}-mcp-server` format, for example `github-mcp-server`. The guide is intended only for projects that already depend on v1.